**Error handling beyond the two named codes**

Code that handles only `unsupported_charset` and `sandbox_egress_restricted` covers just part of what can go wrong when a plugin marketplace `.zip` is checked through the Claude API. The general HTTP errors that any method can return apply here as well, so an error handler needs a path for them. This holds for Validate Plugin Marketplace Archive, `POST /v1/organizations/plugin_marketplaces/validate_archive`, a Plugins API endpoint. Only Claude Enterprise organizations can call it; organizations on Claude Platform (Claude Console), or with HIPAA readiness enabled, cannot.